Amazon Bedrock widens the set of models for the beta `computer_20251124` version of Claude's computer use tool. There, Claude Fable 5.2, Claude Mythos 5.2, Claude Opus 5.5, Claude Sonnet 5.5, and Claude Haiku 5.5 also accept it with the `computer-use-2025-11-24` beta header. Bedrock's InvokeModel API (`bedrock-runtime`) expects the value in the request body instead of a header:

```json
{
  "anthropic_beta": ["computer-use-2025-11-24"]
}
```